**Letting teammates sign in, and knowing what each one can view**

Before colleagues work with a self-hosted Claude Managed Agents server, an administrator may have two questions: how do people sign in, and what is visible to whom? Both concern the console that the server provides. For example, a teammate who wants to start a risk detection check, in which Claude reviews agent sessions, without waiting for the daily one does so from that console. Sign-in setup and the explanation of who sees what are found under the title "Use the console on your server".